**My handler checks for `invalid_request_error` to spot stale thinking blocks, but it fires on everything. What should the condition be?**

That type can't single it out, because every 400 error from the Claude API has the type `invalid_request_error`. The error for a thinking block whose earlier content changed, on models with preserved thinking such as `claude-opus-5-5`, also has no `error.details.error_code`. Your code has to look at the `message` field, an exception to the usual advice against matching error text. In Python:

```python
def is_binding_error(message: str) -> bool:
    return "The block is bound to a different conversation" in message
```

Match only that phrase, since the rest of the message can change.